# Troubleshooting Deno and Bun commands in an Agent Skill

These entries cover Agent Skills whose `SKILL.md` instructions run tools or TypeScript scripts with Deno or Bun.

**A tool started with `deno run` cannot reach files or the network.**
`deno run`, which ships with Deno, runs scripts directly from URLs or specifiers, and it requires permission flags for filesystem or network access. Add the flag that the tool needs, such as `--allow-read`.

**Deno's flags and the tool's flags are mixed together.**
Put `--` between the two sets. Here `--allow-read` belongs to Deno and `--fix` belongs to ESLint:

```bash
deno run --allow-read npm:eslint@9 -- --fix .
```

**A Deno script needs a fresh copy of a dependency.**
Deno caches dependencies globally. Use `--reload` to force a re-fetch. Check the version in the import too: `@1.0.0` is exact and `@^1.0.0` accepts compatible versions, following semver.

```typescript
import * as cheerio from "npm:cheerio@1.0.0";
```

**A package imported with `npm:` fails under Deno.**
Packages with native addons (node-gyp) may not work. Packages that ship pre-built binaries work best. The `npm:` specifier is for npm packages, and `jsr:` is for Deno-native ones.

**Bun does not install a missing package.**
Normally `bun run scripts/extract.ts` auto-installs missing packages at runtime and caches them globally, with no `package.json` or `node_modules` needed:

```typescript
import * as cheerio from "cheerio@1.0.0";
```

A `node_modules` directory anywhere up the directory tree disables auto-install, and Bun then falls back to standard Node.js resolution. Look in the parent directories as well as the skill's own.

**A command in a `references/*.md` file points to the wrong place.**
Script execution paths in code blocks are relative to the skill directory root, because the agent runs commands from there. Write `deno run scripts/extract.ts` in a support file exactly as in `SKILL.md`.